**Q: We nearly swapped Claude models because our agent eval showed slow runs, then someone suspected the database tool. How could the eval have told us?**

With a per-call breakdown. An agentic eval should record tokens, cost and timing for each model call and for each tool call, in addition to the totals for the episode (one full run of a task). When only per-episode figures exist, a slow tool is indistinguishable from a slow model, since both appear as one long duration. With call-level records, you can add up the time spent in model calls and the time spent in the database tool, and see which of them accounts for the delay before you change anything.